**Five passed checks for a Zoom Video SDK WPF app**

Cross-thread safety is addressed twice in one sample reviewed by the Zoom plugin's Windows Video SDK guide, in Anthropic's knowledge-work-plugins repository: images are frozen with `BitmapImage.Freeze()`, and Dispatcher use combines `CheckAccess()` with `BeginInvoke`. Three further checks passed as well. Streams are handled properly thanks to `BitmapCacheOption.OnLoad`, video is throttled to 30fps, and window-close cleanup calls `LeaveSession` and `Cleanup` from `OnClosed`. The sample credited with these five practices is ZoomVideoSDK.WPF.